**What are the format limits for `state`, `redirect_uri` and the PKCE fields in a Claude Platform OAuth PAR call?**

For the pushed authorization request (PAR) in the Claude Platform OAuth beta, `redirect_uri` and `state` can each be up to 2,048 characters. The URI has to match one registered on your app exactly. `state` must be random and used only once, and you check it on the callback.

For PKCE, generate a `code_verifier` of 43 to 128 characters and derive the challenge:

```
code_challenge = BASE64URL(SHA256(code_verifier))
```

Leave the padding off the encoded result, and send `code_challenge_method` as `S256`. Hold on to the verifier, because you send it later when exchanging the authorization code at the token endpoint.